`login_hint`, an OpenID Connect parameter, has no effect on the Claude account used by the Linked billing approval page, and the same is true of `prompt=select_account`. A developer's app can't choose the account. The page shows which account is signed in and lets the person switch, for instance from a personal account to a work one. It can also ask someone who is already signed in to sign in again. Linked billing is a beta feature of the Claude API.